Ingrid administers laptops for a robotics lab, and she placed the AWS files for Claude in `/opt/lab-aws`, outside anyone's home folder. Researchers now want Claude to work on their Linux servers over SSH, and she needs to know where those sessions will look for AWS files.

In Claude Desktop on 3P with Amazon Bedrock, the folder is set by `inferenceBedrockAwsDir` (AWS config directory). Code sessions over SSH read the AWS files from the same folder under the user's home folder on the host. If the folder is not inside the home folder on the local computer, as with `/opt/lab-aws`, the sessions need a launcher. Ingrid can avoid that by moving to a folder such as `~/lab-aws`.

She should also check `inferenceBedrockProfile`. With that key unset, the `default` profile is used, but never from `~/.aws`: there a launcher is needed too.